`workflow_run.status_running`, `workflow_run.status_idle` and `workflow_run.status_ended` are the three status events for a dynamic workflow run in Claude Managed Agents (beta), a run being work that the session's agent starts across session threads. They mean executing, paused and over, in that order of listing. The running and idle events carry `workflow_run_id` to say which run changed. The ended event carries that ID plus a `result` describing the outcome. All three appear on the primary thread's stream and in the session's event list, and they have no webhooks.